**Decision guide: click, hold or hover with the Claude Messages API's `computer` toolset**

Several mouse tools in the `computer` toolset of the Claude Messages API look alike. These questions separate them by what each one does.

**Is the goal an ordinary left click?** The tool is `left_click`, whose input type is `ComputerLeftClickInput`. It clicks the left mouse button at the specified (x, y) pixel coordinate. When `coordinate` is omitted, the click lands wherever the cursor currently is.

**Is the right button needed?** Then `right_click` applies. Its input type is `ComputerRightClickInput`, and it follows the same rule about location: it uses the (x, y) pixel coordinate if one is given and the current cursor position otherwise.

**Should the left button stay down?** The `left_mouse_down` tool, with input type `ComputerLeftMouseDownInput`, presses and holds the left button at the current cursor position. Letting go is a separate action, handled by `left_mouse_up` with input type `ComputerLeftMouseUpInput`, which releases the left button.

**Should the cursor rest over something without a click?** That is the purpose of `mouse_move`, with input type `ComputerMouseMoveInput`, which moves the cursor to a specified (x, y) pixel coordinate. Its description sets a limit on its use: "Use this ONLY to hover without clicking; otherwise use a click action directly."

By that description, a click on a known point calls for a click action used directly. To click the left button at (200, 150), the fitting call is `left_click` with that coordinate, not `mouse_move` to the point first.